Amara develops a Windows app for an international trade association. Members speak several languages, and they want spoken words to appear as text during meetings, ideally translated. One organizer would also like to type the text by hand at times.

The zoom-meeting-sdk-windows skill, part of the partner-built Zoom plugin in Anthropic's knowledge-work-plugins GitHub repository, covers this in its Captions & Transcription Guide at `examples/captions-transcription.md`. The guide deals with live transcription in the Zoom Windows Meeting SDK under three topics: automatic speech-to-text, multi-language translation, and manual closed captions.

The last topic carries a condition. The skill marks manual closed captions as a host feature, which Amara should account for when planning the organizer's request. The automatic transcription and translation topics address the members' main need.